# Worked example: linking `example-corp` for Code Review

Dana holds the Owner role in a Claude Enterprise organization and wants Claude Code's Code Review on repositories in the GitHub organization `example-corp`, which she owns.

She opens **Organization settings > Git providers**, available on Team and Enterprise plans. Her role grants access, and so would the Claude Ship Admin permission. The links listed there go through the Claude GitHub App and also serve Claude Tag and Claude Security.

By default there are two ways to link. In a member connection, a member signs in with GitHub and Claude can link accounts the member owns that already have the app, a personal account included. Dana uses the Owner connection, open to Owners and Claude Ship admins: she clicks the **Connect** or **Add organization** button in the GitHub section and installs the app on `example-corp`. Claude can now act on its repositories as the app. On Enterprise plans, the Compliance API activity type for linking is `github_app_installation_linked`, and unlinking has `github_app_installation_unlinked`.

Next she builds an allowed list. She clicks **Choose organizations**, selects `example-corp`, and clicks **Allow**, a necessary step because linked organizations aren't allowed automatically. A teammate's personal account also needs approval, so she clicks **Allow by name** and types the GitHub username. The page prompts her to connect her own GitHub account first, and doing so from that prompt links no accounts. She then turns on **Only allowed accounts can be linked**.

A colleague asks whether members' cloud sessions are now limited to `example-corp`. Dana says no. Members can still connect GitHub to Claude, and their own cloud sessions run with each member's GitHub access.